**`platform_workspace_member_removed`**

In the Claude Compliance API, `platform_workspace_member_removed` is the activity type recording that a member was removed from a workspace. The response object is `PlatformWorkspaceMemberRemoved`, one of the activity shapes that `GET /v1/compliance/activities` returns in `data`. It has two identifying string fields: `user_id` is the tagged ID of the removed member, and `workspace_id` identifies the workspace. An `actor` field accompanies them.